The compliance activity `inference_hooks_request_denied` is what Anthropic records when an AI security server denies a request. The server is the organization's own HTTPS service in Inference hooks, which only Claude Enterprise organizations can use, and it returns an allow or deny verdict for each governed request. Every denial produces one of these activities, visible in the Activity Feed. The activity carries the `reference_id` that the server returned, which lets the organization match it to a record in its own system.